# Worked example: two PayPal lookups under ticket-deflector

These two cases show what the ticket-deflector skill, part of Anthropic's small-business plugin, tells Claude to do when a PayPal lookup for a customer does not return exactly one transaction. Both follow the skill's gotchas file.

## Case 1: the lookup returns several matches

Suppose the search finds two transactions for the same customer. Auto-picking the newer one and proceeding without telling the owner is the behavior the skill rules out. The gotchas file warns that when a customer has two orders, one refunded and the other not, a simple "most recent" lookup breaks and yields the wrong draft.

Claude is instructed to show every match and pause. The file's example message gives the amount, date and status of each:

> *"Found 2 PayPal transactions for this customer: (1) USD 49.00 · 2026-03-14 · Completed · (2) USD 129.00 · 2026-04-01 · Completed. Which one is this about?"*

The draft is written only after the owner confirms which transaction the message concerns.

## Case 2: the lookup returns nothing

Now suppose no PayPal transaction matches the customer's email. If the draft still said "your refund of USD 64.00 is being processed," the owner would be sending a false claim. That risk is the file's reason for requiring a data gap to show at the point where it affects the message.

Claude is told not to write as though everything were known and then append a footnote. It puts a bracketed notice into the very sentence that depends on the missing record:

> Hi Sarah, thanks for reaching out. I've looked into your order *[Note: No PayPal transaction found for this email — verify order ID before sending]* and want to get this sorted.

The owner sees the gap before sending and can verify the order ID first.